**I'm used to sending an API key. What host and auth does the Bedrock memory store list call use?**

The beta List Memory Stores (Amazon Bedrock) endpoint of the Claude API is served from an AWS host: `https://bedrock.$AWS_REGION.amazonaws.com/anthropic/v1/memory_stores`, where `$AWS_REGION` is your AWS region.

Anthropic's example request authenticates with AWS SigV4 request signing, and it uses three AWS credentials. The access key ID and the secret access key sign the request with the SigV4 string `aws:amz:$AWS_REGION:bedrock`. The session token travels in an `x-amz-security-token` header. In curl, those options are:

```bash
--aws-sigv4 "aws:amz:$AWS_REGION:bedrock" \
--user "$AWS_ACCESS_KEY_ID:$AWS_SECRET_ACCESS_KEY" \
-H "x-amz-security-token: $AWS_SESSION_TOKEN"
```